**`session.thread_status_terminated`: identifiers and example causes**

`session.thread_status_terminated` names the thread that ended with `session_thread_id` and `agent_name`. It is delivered on the session stream of a Claude Managed Agents (beta) multiagent session. Example causes include:

- The thread was archived.
- The thread hit an unrecoverable error.
- The thread was an advisor consultation thread and its consultation ended. An advisor is a model that the primary thread can consult mid-turn for guidance.

These are examples, so a client should not treat the three as a closed set.